**How do I stop the scheduler from dropping unrelated pods onto the nodes where self-hosted Claude Managed Agents runs `runc` sandboxes?**

Taint the nodes. Each sandbox node gets this taint, which keeps other pods off it:

```
cma.anthropic.com/sandbox-node=true:NoSchedule
```

Each one also gets this label:

```
cma.anthropic.com/sandbox-node=true
```

Both are part of the setup, and reserving the nodes is a requirement: nodes that run sandboxes under `runc`, the standard container runtime, must carry no other workloads. Agents' commands share the node's kernel under `runc`, so a kernel flaw can give an agent control of the node and every pod on it. The `runc` RuntimeClass that you create next selects the label and tolerates the taint, which places sandbox pods on these nodes.